**I built my own tool and it's hosted at a public URL. How does it get into Claude?**

Add it as a custom connector. A tool you built yourself that has a public URL is connected as a remote connector, the type that links Claude to a tool through the web. Once added, it is available on all Claude surfaces: web, mobile, Cowork, Claude Desktop and Claude Code. For help with the build itself, see the connector building docs, which cover remote connectors. If your tool ran locally instead, it would be a desktop extension, limited to Claude Desktop and Claude Code.